All of a sports-statistics app's Claude requests go to Google Cloud's Agent Platform, so its backend engineer spends an afternoon searching Agent Platform for a call that names the bucket and encryption key for stored prompt copies. He finds nothing that does it.

He is looking in the wrong place. For Enterprise Frontier Safeguards (EFS) on Agent Platform, the data controls API sets a project's Cloud Storage buckets and, optionally, its Cloud KMS keys. That API is called on the Claude API, not on Agent Platform. Both EFS and the data controls API are in beta.

Calling it requires a Claude Console organization that isn't managed through a cloud provider, proof of project ownership, and Anthropic's approval to set keys and buckets. A bucket he sets goes unused until the project is opted in, as the account team's setup guide describes.